**If I fall back from Claude Fable 5.1 to Claude Opus 5 mid-chat, does the call fail? Do I lose the reasoning for good?**

The call succeeds, and the loss is limited to that request. Claude Opus 5 and Claude Fable 5 cannot read `thinking` blocks (stored reasoning) produced by Claude Fable 5.1, so replaying those blocks to either model is a downgrade. The Claude API leaves the unreadable blocks out of that call, and the older model answers without that reasoning. You are not billed for the dropped tokens. The API never edits your `messages` array either, so the Claude Fable 5.1 blocks remain in your history exactly where you stored them.